**`js_media.min.js` and the Content Security Policy on Firefox**

`js_media.min.js` uses WebAssembly execution, and a page's Content Security Policy (CSP) can block it. The Zoom plugin's Video SDK web troubleshooting guide gives this as the cause when a session joins on Firefox but the media pipeline is flaky or blank. Its fix is to make sure the CSP `script-src` directive includes these values:

```text
'wasm-unsafe-eval' 'unsafe-eval'
```

The required Zoom domains must also stay in `script-src`, and `worker-src blob:` must be allowed.